Nadia administers Claude Code for an engineering department. Her monitoring backend shows no usage data even though she enabled export, and she also suspects a typo in the effort cap of a gateway policy.

Claude Code 2.1.328 (November 19, 2026) added a check for each problem. For the missing data, `/status` and `claude doctor` show a notice when an OpenTelemetry exporter has no endpoint and its data would likely be lost. Nadia runs this on an affected machine, or opens `/status` in a session:

```
claude doctor
```

If the notice appears, the exporter needs an endpoint.

For the policy, the Claude apps gateway gives a startup warning when a policy's `maxEffortLevel` is not a valid effort level. She reads the warnings when the gateway starts and corrects any value that it flags.